**A minimal `server.json` for a remote MCP server**

A data engineer at ACME has a reporting service running behind a web address and an empty file open in her editor. She wants the smallest sensible description that lists it as a Model Context Protocol (MCP) server reached over the network.

For the MCP Registry, which is in preview, she writes this `server.json`:

```json
{
  "$schema": "https://static.modelcontextprotocol.io/schemas/2025-12-11/server.schema.json",
  "name": "com.example/acme-analytics",
  "title": "ACME Analytics",
  "description": "Real-time business intelligence and reporting platform",
  "version": "2.0.0",
  "remotes": [
    {
      "type": "streamable-http",
      "url": "https://analytics.example.com/mcp"
    }
  ]
}
```

The `$schema` line points to the 2025-12-11 server schema. The `name`, `title`, `description` and `version` fields describe the server. The `remotes` array marks it as remote, and its one entry gives the transport, Streamable HTTP, and the endpoint. The server must be publicly accessible at that `url`.